**Stopping users from returning to the profile's configuration**

Users on a Claude Desktop device that has moved to the Enterprise Admin Console can still switch back to the old managed profile's configuration, through the sign-in screen or the account menu, for as long as the profile holds its inference provider and bootstrap keys. Deleting those keys from the profile is the cleanup step after the move. One setting looks like a substitute but isn't: the profile still appears in the **Which organization do you want to work in?** question even with **Require this organization in Claude Desktop**.